Before adding a tool to a very small task on the Claude API, a developer should weigh the time it costs. No tool call comes without at least one extra round trip, and for lightweight work that overhead can exceed the work itself. If waiting on the call would account for most of a trivial response, a tool is a poor match. The cost at issue is called tool-calling latency, and it is one of the reasons to skip tool use.